# Pairing session: a server called `localhost:8080`

Two developers are moving a Python support bot, which uses the MCP connector, to Claude Sonnet 5.6.

**Ines:** The first request came back with a 400, and it's about our server name.

**Tomas:** You named it `localhost:8080`. The colon is an unsupported character for Claude Sonnet 5.6. The model also rejects a name that's empty or too long, and the error gives the limits.

**Ines:** What's safe?

**Tomas:** A short name of ASCII letters, digits, hyphens and underscores, such as `example-mcp`, needs no change. For anything else, send Claude Sonnet 5.6 a request listing the server and see whether it passes.

**Ines:** I'll call it `support-local` in `mcp_servers`.

**Tomas:** Change it in `tools` as well. The Go service spells those fields `MCPServers` and `Tools`, C# uses `McpServers` and `Tools`, and Java and PHP use `mcpServers`.

**Ines:** And the chats that are still open?

**Tomas:** Each `mcp_tool_use` block that you send back has a `server_name` to update. That's `serverName` in Java and PHP, or `ServerName` in C# and Go. Rewriting it edits earlier turns, which Claude Sonnet 5.6 rejects by default. Send the `thinking-binding-controls-2026-08-01` beta header and use `"drop_block"` until each of those conversations ends:

```json
{
  "model": "claude-sonnet-5-6",
  "max_tokens": 16000,
  "thinking": {
    "type": "adaptive",
    "block_binding": { "prefix_mismatch_behavior": "drop_block" }
  },
  "messages": [{ "role": "user", "content": "..." }]
}
```

**Ines:** Why not leave it on everywhere?

**Tomas:** It's a stopgap. The API drops the failing thinking blocks and lists them in `input_transformations`, and dropping blocks can raise output tokens.